A consultant has promised three clients the same script, which reports the connectors that their people are barred from asking for in claude.ai. The first client is a Claude Enterprise organization, the second is a Claude Platform (Claude Console) organization, and the third is on Claude Enterprise with HIPAA readiness enabled. The script would rely on the Connectors API, specifically `GET /v1/organizations/connector_request_blocks`, and only the first client can use it. The Connectors API is in beta and is available to Claude Enterprise organizations only. It is not available to Claude Platform (Claude Console) organizations, which rules out the second client, nor to organizations with HIPAA readiness enabled, which rules out the third. For the eligible client, every call needs `anthropic-beta: ce-connectors-2026-09-16`.